Turn-scoped reminders in Claude API tool loops are `role: "system"` messages marked with `clear_at` (beta `mid-conversation-system-clear-at-2026-08-21`, same models and platforms as mid-conversation system messages).

```json
{"role": "system", "content": "Cite the file you changed.", "clear_at": "next_user_message"}
```

The application appends a new copy after each `tool_result` message and leaves older copies where they are. A copy renders for one turn. After that it is cleared, which means it costs no input tokens yet remains part of the prefix. Claude Sonnet 5.5 can ignore these reminders, so on that model they should not follow every tool result.